"Can we keep the conversation records in one place and the case files somewhere else?" asks the lead developer of a furniture-assembly help bot. On Claude Platform the answer is no, although both can live in the company's own cloud account.

The feature is customer-owned storage, part of Enterprise Frontier Safeguards (EFS, in beta), which keeps a workspace's Sealed Safety Data in a bucket you own. That bucket can also receive the workspace's Transcripts and Safety Cases. Setting this up takes two steps in a fixed order: check that the bucket can receive them, and then select it for the workspace.

The two kinds of file travel as a pair. Transcripts and Safety Cases go to the same bucket, and you can't select one without the other, so the developer should plan for a single destination holding both.